**Why `session.status_idle` isn't the trigger for async tool calls**

`session.status_idle` is the event that a Claude Managed Agents (beta) session emits when it goes idle. In a session with async tools, where the agent keeps working while tool calls run, a client shouldn't wait for this event before handling a call. The session stays `running` while other work continues, so an idle event for the call might never arrive, and a webhook for it might not either. The client should keep an event stream open and act on each tool call's own event.